Web search can be switched on or off for a Claude Managed Agents agent independently of the `agent_toolset_20260401` toolset's `default_config`, because the per-tool value overrides that default setting. The switch is a Boolean that decides whether the tool is available to Claude. In Terraform configurations that use the Anthropic provider's `anthropic_beta_agent` resource, it is written as `tools.agent_toolset_20260401.configs.web_search.enabled`.

```terraform
# inside tools.agent_toolset_20260401.configs.web_search
enabled = true
```